**If the sandbox migration goes badly, I assume we just downgrade GKE to 1.35 and reinstall self-hosted Claude Managed Agents 0.16.0?**

That fallback disappears at the first step. The move from the Agent Sandbox `v1alpha1` API to `v1beta1` begins by getting GKE to serve both APIs. For a cluster earlier than 1.36.3-gke.1767000, that means upgrading it to 1.36.3-gke.1767000 or a later 1.36 version.

GKE can't return to 1.35 after the upgrade, and rolling self-hosted Claude Managed Agents back to release 0.16.0 or earlier needs 1.35. If you're upgrading the product as well on a cluster before 1.36.3-gke.1767000, finish that upgrade first and move only when you're sure that you'll keep the new release.